**Our desktop app isn't a public client. Are loopback callbacks such as `127.0.0.1` still allowed for Claude sign-in, and must the port be fixed?**

They're allowed, and the port doesn't have to be fixed. For signing in with Claude (beta), a desktop or CLI app of either client type can receive the callback on `localhost`, `127.0.0.1`, or `[::1]`.

To accept any port, register the redirect URI with an asterisk in the port position:

```
http://localhost:*/callback
```

The asterisk is for registration only. The `redirect_uri` that your app sends has to contain the real port. If the app happens to be listening on port 49152, for instance, it sends:

```
http://localhost:49152/callback
```